`ANTHROPIC_AUTH_TOKEN` and `ANTHROPIC_API_KEY` are the two variables to suspect when a workload set up for Workload Identity Federation gets answers from Claude yet leaves no trace of a token exchange. That combination means the Anthropic SDK signed in with some other credential instead of exchanging the workload's Idira Secure Workload Access identity token. Unset both variables, run the call again, and look for a successful exchange on the Authentication events tab in the Claude Console.